**Question:** For a multi-call Claude agent that thinks before answering, how do you turn all those calls into a task time and a "user sees something" time?

**Answer:** The Claude Cookbook's latency eval for the Claude API uses two formulas. A task's total seconds are the sum of its calls' TTLTs, where TTLT (time to last token) is how long one call takes to return its full response.

Time to the first visible token looks only at the task's first call. Take the time that call returned its first token, where a thinking token counts, and add the time the call spent thinking. The thinking time is an estimate: the call's thinking tokens divided by its output speed. In that eval, tools are simulated and network time is fixed, so both figures isolate the model.